**The `io.modelcontextprotocol/clientCapabilities` field on each call**

On Model Context Protocol (MCP) specification version 2026-07-28, this field is where Claude states which kinds of request it can take:

```
params._meta["io.modelcontextprotocol/clientCapabilities"]
```

A server should read it on every `tools/call`, since the value can differ from one call to the next. When a call declares no `elicitation` (form or link requests for the person's input), the server shouldn't ask and should return an ordinary result that says what's missing. A declared capability is no promise that a person sees the request.